To check a quotation against the recording, a user can click a line of the transcript in the Claude chat and hear the audio from there. The same chat reports progress during transcription, lists earlier transcripts in a library, and includes an editor whose subtitles download in SRT or WebVTT format. These in-chat views are supplied by the Scriptivox plugin.